Six nurses from the same ward want a long weekend away together. Amara usually ends up organizing, fronting the money and chasing everyone for repayment. This year she wants the group to decide together and each person to cover only their own part. She has seen AUTONOMAD, a travel plugin in the Claude marketplace, and wonders whether she can set this up by talking to Claude.

She cannot do it through Claude. AUTONOMAD does offer what she wants under the name group trips, in which everyone votes and pays only their own share. Its listing states, however, that group trips are available only on the AUTONOMAD website and its iOS and Android apps. To get the voting and the split payment, Amara has to plan the weekend on the website or in one of those apps.